An MCP tunnel isn't needed for internal tools in self-hosted Claude Managed Agents. The server that you host makes its connections to Model Context Protocol (MCP) servers, the services that give agents tools, from inside your network. Those connections are restricted to hosts on your allowlist. That list has no entries at first, so each MCP host must be added before the server will connect to it.